**Client work created by Claude's tool features**

Several tool features on the Claude API change what an application has to do with a response. Three of them concern how tool calls arrive.

Parallel tool use means that a single response from Claude can contain several tool calls. The application runs the tools and returns their results, and the results have to follow formatting rules for parallel calling to keep working. An application that wants one call at a time can disable parallel calls.

Fine-grained tool streaming changes the timing of tool inputs. The input to a tool is streamed while it is being written, so the client sees it before it is finished. As a consequence, the client must be ready for JSON that is partial or invalid.

Programmatic tool calling, abbreviated PTC, changes where a call comes from. A script is executed, and code inside that script invokes the tools.

A fourth feature, the code execution tool, raises a different pair of questions: how files reach the code, and where the code runs. It supports file upload, and it supports reusing a container.

These features can be told apart by the question that each one answers. How many calls can one response hold? That is parallel tool use. When does the client see a tool's input? That is fine-grained tool streaming. Can code call the tools? That is PTC. Can uploaded files and an existing container be used for running code? That is the code execution tool.